**Replacement CA for a supplied server certificate: who makes it and how**

The replacement CA is the new certificate authority that will sign the server certificate you supply to a Claude Enterprise MCP tunnel. You create it yourself, in your certificate system. It must be a self-signed root CA that meets all of the tunnel's CA certificate requirements, and it's dedicated to the tunnel. Save its certificate under the name `ca.crt`, in a new directory. An Owner then helps you add it to the tunnel.